A hobbyist's greenhouse agent reads humidity logs from a small computer in the shed. She figures that once the agent's commands run on that computer, the whole exchange with Claude will live in the shed too.

Claude Managed Agents (beta) can run the commands there through a self-hosted sandbox, where a program she operates, called a worker, executes bash and file tool calls. The exchange itself still travels. Claude runs on Anthropic's side and needs the result of each tool call, so the conversation history and tool results go to the Managed Agents service that Anthropic operates. A cloud environment, where Anthropic hosts the sandbox, sends them to the same place. If the agent prints last night's humidity readings, that output leaves the shed as a tool result. The choice of environment settles where tools execute, not where the conversation goes.